`Resources.Delete` orders its IDs differently from its sibling methods under `client.Beta.Sessions.Resources` in the Anthropic Go SDK. For Claude Managed Agents (beta), `Add` and `List` receive the session ID right after the context. `Delete` puts the resource ID (the `sesrsc_...` value that `Add` returns) in that position and moves the session ID into the `SessionID` field of its params.

```go
listed, err := client.Beta.Sessions.Resources.List(ctx, session.ID, anthropic.BetaSessionResourceListParams{})

_, err = client.Beta.Sessions.Resources.Delete(ctx, resource.ID, anthropic.BetaSessionResourceDeleteParams{
    SessionID: session.ID,
})
```